**Why a Bun helper stopped fetching its packages**

Rafael, a freelance developer, wrote a TypeScript helper for his agent that ran fine alone. After he moved it inside a larger JavaScript project, it no longer installed its missing library.

The helper is a Bun script in an Agent Skill's `scripts/` directory. Such a script needs no `package.json` or `node_modules`, and TypeScript works natively. Bun auto-installs missing packages at runtime and caches them globally, so the first run downloads and later runs are near-instant. The version is pinned in the import path:

```typescript
import * as cheerio from "cheerio@1.0.0";
```

```bash
bun run scripts/extract.ts
```

The exception explains his symptom. When a `node_modules` directory exists anywhere up the directory tree, auto-install is disabled and Bun falls back to standard Node.js resolution. The larger project had one in a parent folder.